To make an object in a Slack GIF look as if it is trembling, its position needs to swing back and forth from frame to frame. Feeding the frame index into `math.sin()` or `math.cos()` gives that oscillating offset, which is then added to the object's x and/or y coordinate, with a little randomness mixed in for a natural feel. This is the shake or vibrate recipe in the slack-gif-creator skill from Anthropic's anthropics/skills repository.